`input_examples`, the field that holds sample inputs on a Claude API tool definition, adds to a request's prompt tokens. An example made of a few flat values, such as `{"location": "San Francisco, CA", "unit": "fahrenheit"}`, costs about 100 tokens. One that contains nested objects costs about 200 tokens.